`/new-sdk-app`, the project-creation command of Anthropic's Agent SDK Development Plugin, does the setup work for a new Claude Agent SDK application. It checks for the latest version of the SDK and installs it. It creates the necessary project files and configuration, and it sets up the environment files `.env.example` and `.gitignore`. The command also provides a working example tailored to the user's use case.